# Code review: summarizing `mcp_server_managed_auth_updated` activities in Python

This Python helper prints a line for each `mcp_server_managed_auth_updated` activity from the Claude Compliance API (GET `/v1/compliance/activities`). That activity records changes to an MCP server's enterprise managed authorization (auto-connect) settings. `event` is one parsed item of `data`.

```python
def summarize(event):
    scopes = event.get("allowed_scopes") or "unrestricted"
    was_on = bool(event.get("previous_managed_auth_enabled"))
    reachable = event.get("managed_auth_enabled")
    return scopes, was_on, reachable
```

**Line 2 inverts a case.** `allowed_scopes` is a space-delimited string of the OAuth scopes that managed authorization may request after the change. An empty string means that the restriction permits no scopes, yet `or` labels it "unrestricted". Null has two readings: no restriction is configured, or the server has no managed authorization settings.

**Line 3 hides history.** Fields prefixed "previous_" show the state before the change and are null when no settings existed, as with every newly added server. `bool()` merges that with "explicitly disabled". Unprefixed fields show the state afterwards and are null when no settings remain.

**Line 4 is misnamed.** `managed_auth_enabled` covers one path only: members whose role permits it are authorized with an identity assertion issued on their behalf. Whether members may authorize through their own sign-in and consent is `individual_auth_enabled`.

**Missing field.** `built_in_roles_included` tells whether managed authorization also reaches holders of built-in roles (such as User, Admin or Owner), beyond members whose custom role grants it. It is reported on every change, independent of how built-in role access is configured.

```python
def summarize(event):
    raw = event.get("allowed_scopes")
    return {
        "scopes": None if raw is None else raw.split(),
        "managed_before": event.get("previous_managed_auth_enabled"),
        "managed": event.get("managed_auth_enabled"),
        "individual": event.get("individual_auth_enabled"),
        "built_in_roles": event.get("built_in_roles_included"),
    }
```